From a terminal, an administrator of a Claude Enterprise organization can print the default Claude Code managed settings with one curl request. It sends the version header, the required beta header, and a Bearer token, which must be an organization-level Admin API key scoped with `read:claude_code_managed_settings`.

```bash
curl https://api.anthropic.com/v1/organizations/claude_code/managed_settings/rbac_group_default \
    -H 'anthropic-version: 2026-10-21' \
    -H 'anthropic-beta: ce-claude-code-managed-settings-2026-10-06' \
    -H "Authorization: Bearer $ANTHROPIC_API_KEY"
```

That command invokes the beta Claude API operation Get RBAC Group Default Claude Code Managed Settings.